A team lead at a travel startup wants to spot which agent sessions consume the most tokens. Until now he has opened sessions one at a time and written the numbers in a notebook.

List Sessions for Managed Agents on Amazon Bedrock (beta, `GET /anthropic/v1/sessions`) includes cumulative token usage with each session. In a list response the `usage` object contains only two counters:

```json
"usage": {
  "input_tokens": 0,
  "output_tokens": 0
}
```

`input_tokens` is the total of input tokens consumed across all turns of the session, and `output_tokens` is the total generated across all turns. A list returns no other usage figures. His ranking script should allow for gaps, because `usage` can be null and each of the two numbers is optional.